A user who updates Claude Desktop on third-party (3P) to 19.56994.0 or newer may find that an existing project chat, where Claude coordinates a project's threads, now begins in **Auto** permission mode instead of **Manual**. That happens when the model is able to run Auto mode, the user never selected another mode for that chat, and the administrator's configuration holds `true` for one key. Older releases always begin in **Manual**, as do deployments that leave that key unset or `false`. The key is `autoModeEnabled`.